Conflicts with the next codegen push are the reason the Anthropic Rust SDK keeps generator-only files, including `.stats.yml` and `scripts/mock-spec.json.gz`, out of contributors' commits and discourages edits to generated workflows in `.github/workflows`. Comments that label code as generated or hand-written are not to be added either. These instructions are in the CLAUDE.md of anthropics/anthropic-sdk-rust, a file that the generator itself writes apart from "This repository's own rules", just as it writes `REVIEW.md`.